**Q: One install of our Claude Enterprise MCP tunnel stack lost its connect token to expiry, and claude.ai never showed a warning. Bug?**

That matches how the warning works. The tunnel's page warns 30 days before the *last valid* connect token or certificate authority (CA) expires. When a tunnel has several installs and another install's token or CA runs longer, the page says nothing about the one that expires sooner.

Two more gaps exist. Server certificates are never part of the warning, and 30 days is too little notice for the "Your own CA" option, whose CA needs replacing more than 90 days ahead. Keep your own reminder for each credential, using the token dates shown on the tunnel's page.